`prependPlugins`, `appendPlugins` and `enabledPlugins` values in Claude Code's cache of server-managed settings have limited power until the session's fetch confirms the payload. During that time they can't remove Claude Code's built-in guard, change its position or turn it off. A second limit applies on machines where an endpoint-managed source, such as MDM policy or a managed settings file, lists or enables plugins of its own: a plugin enabled only by a cached list counts as the user's, not the organization's, until confirmation.